**"I gave it the repo, so why is it asking which code I mean?"**

Priya administers Slack for a mobile team. Last week she added the iOS repository to a bundle, the group of grants in Claude Tag settings whose places decide which channels can use its repositories. Today a developer posts "fix the crash on login" in the channel, and Claude has no code in front of it.

Nothing is broken. In Claude Tag, granting a GitHub repository in a bundle makes it *available* in every channel where the bundle applies, but the grant doesn't clone anything. Each session begins with no repositories checked out. Claude clones one when the request names it, or when someone in the thread says which repository to add.

Priya's fix is a team habit: name the repository in the first message of any code task, such as "In the iOS app repository, fix the crash on login."